Asking a user which features they need, which environment applies, how urgent a task is, or how much code to analyze are recurring needs in interactive Claude Code slash commands. Templates exist for all four. The environment choices are Development, Staging and Production; the priority choices are Critical, High, Medium and Low; the scope choices are Current file, Current directory and Entire project. Multiple selection through `multiSelect: true` appears only in the features template. These are the common AskUserQuestion patterns in the command-development skill of Anthropic's plugin-dev plugin.